Every two weeks Ngozi, an engineering team lead, runs a look-back meeting on what went well and what didn't. Half the team is remote, so she holds sticky notes up to the camera and types everyone's ideas into a list afterward.

Claude Whiteboards fits this meeting. It is a named kind of Claude artifact, best for a shared board where a team and Claude map out ideas together, like planning a launch or running a retro. Ngozi's meeting is exactly such a retro, and the board gives her teammates and Claude one place to lay out the ideas.

Claude Whiteboards is in beta and is for paid plans. Ngozi can ask for it by name in a conversation ("Make a Claude Whiteboards board for our sprint retro") or describe the session and let Claude pick the kind of artifact.